Why a user left a meeting is expressed as a numeric reason code in Zoom's Meeting SDK Web Client View. Self-initiated exits are 2 (SELF_LEAVE_FROM_IN_MEETING), 3 (SELF_LEAVE_FROM_WAITING_ROOM) and 4 (SELF_LEAVE_FROM_WAITING_FOR_HOST_START). Removals are 6 (KICK_OUT_FROM_MEETING) and 7 (KICK_OUT_FROM_WAITING_ROOM). The rest are 1 (HOST_ENDED_MEETING), 5 (MEETING_TRANSFER), 8 (LEAVE_FROM_DISCLAIMER) and 0 (OTHER). The Zoom plugin's Client View skill attaches these codes to the `onUserLeave` event.

```javascript
ZoomMtg.inMeetingServiceListener('onUserLeave', (data) => {
  console.log('User left:', data);
});
```